How does a spreadsheet on a developer's laptop end up somewhere an agent can open it? It first goes up through the Files API, and is then mounted into the sandbox of the session that will use it. This upload-then-mount route is how Claude Managed Agents (beta, header `managed-agents-2026-04-01`) supplies files. Sessions running on Amazon Bedrock follow a different route, which does not involve the Files API.